**No new sandboxes until agents are paused again**

Keeping sandboxes off while you restore a self-hosted Claude Managed Agents database takes one action before the restore and one restraint after it. With Docker Compose, the action is stopping the `sandbox` service, and the restraint is starting only `cma-server`, along with `lb` when `docker-compose.scale.yml` is in use. With Kubernetes, the restraint is postponing any upgrade of the sandbox chart, which would start sandboxes. The action there leaves running pods alive, so suspect sandboxes need separate stops: it is scaling every `cma-dispatcher` Deployment to 0.